**Q: `openshell status` exited 0 after my install, so the gateway is fine and I can continue the Claude Managed Agents quickstart, correct?**

That exit code doesn't prove it. `openshell status` exits 0 even with no gateway configured, so it is unsuitable for this check. The gateway is the local NVIDIA OpenShell service that creates sandboxes, and the OpenShell quickstart in anthropics/claude-quickstarts checks it this way:

```sh
openshell sandbox list   # "No sandboxes found." and exit 0
```

On a healthy fresh install, the command prints "No sandboxes found." and exits 0. If the list fails, the debugging table in `../CLAUDE.md`, one directory above the quickstart, has rows for no gateway registered and for a host that is itself a Kubernetes pod.